`DiffDialog` is the Claude Code keybinding context for diff viewer navigation, and its actions reach only the earlier diff viewer. `/diff` opens that viewer under two conditions: you are outside fullscreen rendering, and you have disabled the `cc-plugin-diff` mod in `/plugin`. While the mod is enabled, `/diff` opens the diff dialog instead, and the `DiffDialog` actions do not reach it.